**I see `ttlMs` and `cacheScope` in MCP skills responses. Are they optional? And if a result is still fresh, can I take that as proof the content is intact?**

They are required, and they prove nothing about integrity. In the Model Context Protocol (MCP) Skills extension, results of both `skills/list` and `skills/get` MUST include `resultType: "complete"`, `ttlMs`, and `cacheScope`. On protocol revision `2026-07-28` or later, those fields of a result look like this, with example cache values:

```json
{
  "resultType": "complete",
  "ttlMs": 300000,
  "cacheScope": "public"
}
```

The two cache fields describe freshness and sharing. They do not provide content integrity, so a fresh cached result should not be treated as verified content.